The **Claude Platform on AWS** service page in the AWS Console is the starting point for Enterprise Frontier Safeguards (beta) setup. Select **Admin** there and click **Sign in** to get the Admin role in the Claude Console. Do this before following any Claude Console link, since each link opens in the Anthropic organization your browser is signed in to at that moment.